**Q: How does the Harness MCP Server actually expose Harness to a client?**

It does so through three kinds of things: tools, resources, and prompts, which the listing describes as consolidated. The Harness MCP Server, a plugin in the Claude marketplace, uses these to give clients access to Harness platform workflows. The clients it serves are MCP-compatible ones, meaning applications that speak MCP (Model Context Protocol). The listing frames its audience as MCP-compatible clients in general and names no single application as the requirement. The Harness areas that it connects AI agents to are CI/CD, code repositories, pull requests, services, environments, and feature flags.